`BetaManagedAgentsUserToolConfirmationEvent` is the server's echo of a tool confirmation in a Claude Managed Agents (beta) stream. For a custom tool call that needed approval, a C# client runs the tool only when this echo has `ProcessedAt != null` and `Result == "allow"`, because a confirmation that is merely queued can still be dropped. Allowed calls wait in a dictionary keyed by call ID; `Run` is your helper that executes the tool.

```csharp
Dictionary<string, BetaManagedAgentsAgentCustomToolUseEvent> approved = [];

// inside switch (e.Value)
case BetaManagedAgentsUserToolConfirmationEvent echo when echo.ProcessedAt != null:
    if (approved.Remove(echo.ToolUseID, out var confirmed) && echo.Result == "allow") await Run(confirmed);
    break;
```